**Is it true Notability chose Claude for its study feature partly because of the quality of the quiz questions?**

Yes, according to Marc Provost, Chief Product Officer at Notability, the note-taking app. He said: "Claude performed much better than other models, for example, on generating questions that were accurate, challenging, and varied." Summarizing counted just as much, because Notability Learn, the app's AI study layer, also condenses long, complex material on a student's behalf. On that point Provost said, "Claude's ability to synthesize information is unmatched, enabling Notability to automatically take notes without missing a beat." Both judgments are Provost's own, given in Anthropic's customer story about Notability.